A newly hired systems administrator at a consulting firm is asked to check whether Claude can currently look things up online for the firm's Enterprise organization. He has the settings open but doesn't know where to look.

The control he wants is the Web search switch. In Claude's Capabilities settings, it appears under Data sources, and he reaches that page through Organization settings > Capabilities. Web search lets Claude search the web and read linked pages.

Anthropic's changelog entry of December 16, 2026 gives him a reason to check soon. It said web search would turn on by default on January 15, 2027 for existing Enterprise organizations with no saved setting for it, while organizations with HIPAA or CMEK and those on K-12 programs aren't affected. Selecting Keep disabled in Capabilities before that date keeps it off.